An administrator at a public agency using Claude for Government compares notes with a friend at a private company. The friend's monitoring system shows prompts and tool outputs from Claude in Word, while his own shows fewer kinds of content, and he wonders whether something is broken.

The difference can come from how the collector was delivered. In Claude for M365, a custom OpenTelemetry collector is the endpoint that receives the add-in's activity records. It normally gets spans without Anthropic's allowlist filter, including session identifiers, surface, tool inputs and outputs, prompt content, and document references. When an administrator-managed settings document delivers the collector, as the one delivered by Claude for Government does, the collector receives only the content categories that this document selects. To learn why a category is absent, he should check which categories the settings document selects.